The teardown step in a recipe app's nightly test suite simply closes the client connection. Each test runs a meal-planning agent that chats while a slow price lookup finishes, and the developer figures that disconnecting leaves nothing behind.

Something does remain. The tests use async tools in Claude Managed Agents, a beta feature that lets the agent respond to messages while its tool calls run, enabled by setting `async_tools` to `{"type": "enabled"}` at session creation. A Managed Agents session, with or without async tools, is a stateful resource, and its transcript persists until you delete it. If the developer wants the nightly transcripts gone, the teardown step has to delete them.

Zero data retention (ZDR) does not do that job for him. The feature is not eligible for ZDR, except for self-hosted Managed Agents under Legacy ZDR.